A one-day credential got a crossword-hint prototype through its demo. The next afternoon an investor asks to see it again, every Claude API call is rejected, and the developer looks in the Claude Console for a switch to revive the credential.

An expired Developer API key answers each request with a 401 `authentication_error`, and there is no way to turn it back on. Deleting it is the only action left. Access returns when she creates a new key and gives it to the prototype, for instance through the `ANTHROPIC_API_KEY` environment variable that the SDK and CLI read.

The lack of notice has an explanation too. Anthropic emails a key's creator ahead of expiry when the key lasts at least 3 days, and a 1-day key falls short of that. A 7-day or 30-day replacement would qualify for the email.